`voyage-code-4`, `voyage-finance-2`, and `voyage-law-2` are text embedding models from Voyage AI by MongoDB, each tuned for one kind of content. The first targets code retrieval and agentic coding applications. The second is optimized for finance retrieval and RAG (retrieval-augmented generation), and the third for legal retrieval and RAG. `voyage-code-4` belongs to the latest generation, whereas the finance and legal models are listed as previous generation.